**Change review: disabling streaming on a self-hosted Claude Managed Agents server**

*Proposed change:* "Our model gateway, which carries the server's model calls, buffers replies, and we can't turn that off. Long replies fail. The server uses a provider other than `gateway` and has `inference.model_fallback` set. The plan is to switch to `gateway`, set `inference.gateway.streaming` to `false`, and apply."

*Review comments:*

**The goal is sound.** Turning off streaming is the right fallback when buffering can't be disabled. It's also worth doing soon. Whenever buffering holds a streamed reply past `limits.stream_idle_timeout`, 5 minutes by default, the server retries until the turn fails, and you might be billed for each of those attempts.

**Blocking: the server won't start.** The `gateway` provider doesn't accept `inference.model_fallback`. Remove it before the switch, and look for any other settings that `gateway` doesn't accept, because those prevent startup too.

**Blocking: a step is missing.** The plan never touches read timeouts. Raise them on the gateway and on its proxies to match `limits.model_call_timeout`, which is 20 minutes by default.

*Revised plan:*

1. Raise the gateway and proxy read timeouts to match `limits.model_call_timeout`.
2. Remove `inference.model_fallback` and any other unaccepted settings, then switch to the `gateway` provider.
3. Set `inference.gateway.streaming` to `false` and apply the change.

*Verdict:* Approved with the revised plan.